**I'm mapping Compliance API activity records into a database table. Where do I find who did something and what they did?**

Each Activity Feed record sits in the response's `data` array, next to the top-level `has_more`, `first_id`, and `last_id`. Who acted is in `actor`, and what happened is in `type`. Here is a chat creation:

```json
{
  "id": "activity_01DeFgHjKmNpQrStUvWxYzAb",
  "created_at": "2026-04-10T08:09:10Z",
  "organization_id": "org_01Wv6QeBcDfGhJkLmNpQrSt8",
  "organization_uuid": "abcdef01-2345-6789-abcd-ef0123456789",
  "actor": {
    "type": "user_actor",
    "email_address": "user@example.com",
    "user_id": "user_01TuVwXyZaBcDeFgH2JkLmN4",
    "ip_address": "192.0.2.34",
    "user_agent": "Mozilla/5.0..."
  },
  "type": "claude_chat_created",
  "claude_chat_id": "claude_chat_01CdEfGhJkMnPqRsTuVwXyZa",
  "claude_project_id": "claude_proj_01KGp4eZNug9ri4kE35RSppq"
}
```

Note that `type` appears twice: inside `actor` it names the kind of actor (`user_actor`), and at the top level it names the activity. Fields like `claude_chat_id` and `claude_project_id` identify the chat and project involved.